Results keep appearing at a meal-kit company with no matching entries in the developer's prompt log: a finished report here, a repository scan there. She suspects dropped requests and starts checking her load balancer.

Nothing was dropped. Her log is fed by Inference hooks, which send a Claude Enterprise organization's governed requests to its AI security server. Governed requests are the inference requests behind a user's conversation or session. Some features that Anthropic runs for the organization make model calls of their own. Those calls aren't governed and aren't sent to the endpoint, and the organization sees their results but not their transcripts.

They include Claude Approvals (beta), Claude Security scans (beta), Code Review (research preview) and smart reports. Related user activity can still be governed, for example what someone types or uploads when creating a smart report.